# Code review: a shell loop that backs up plugin versions

The script under review calls the Download Plugin Version Archive endpoint of Anthropic's Plugins API, from a Claude Enterprise organization, to keep a local copy of each Plugin Version's `.zip` archive. The submitted draft:

```bash
while read PLUGIN_ID VERSION; do
  curl -OJ https://api.anthropic.com/v1/organizations/plugins/$PLUGIN_ID/versions/$VERSION/content \
      -H "Authorization: Bearer $ANTHROPIC_API_KEY"
done < versions.txt
```

**Headers.** The draft sends neither `anthropic-beta` nor `anthropic-version`. Skipping `anthropic-beta: ce-plugins-2026-09-01` is allowed, because the endpoint accepts that header without requiring it. A request that skips it must carry `anthropic-version`, though, so please add `anthropic-version: 2026-10-21`.

**File names.** curl's `-OJ` options save under the filename the server suggests. The endpoint sends the `application/zip` body as an attachment and derives its filename from the Plugin's name, which does not yield a unique value, so separate downloads can collide. The plugin ID and version ID from the path should form the name.

**Pacing.** Nothing slows the loop. The limit is 300 requests per minute, counted for the organization the key was created in, or for the parent organization when the key has no organization of its own. All Plugins API `GET` and validation requests draw on the same 300, so this script cannot assume the full allowance. A one-second pause holds it to at most 60 per minute.

Suggested revision:

```bash
while read PLUGIN_ID VERSION; do
  curl https://api.anthropic.com/v1/organizations/plugins/$PLUGIN_ID/versions/$VERSION/content \
      -H 'anthropic-version: 2026-10-21' \
      -H "Authorization: Bearer $ANTHROPIC_API_KEY" \
      -o "$PLUGIN_ID-$VERSION.zip"
  sleep 1
done < versions.txt
```